**About 838 hours a month from one department**

An estimated ~838 hours per month were saved by a single department's 21 implemented Claude use cases, while 15 additional departments had not yet finished documenting theirs. That department also had 55 further use cases in its pipeline and ranked first in the company for implementations. It was HR at Jamf, the Apple device management company profiled in an Anthropic case study about Claude Enterprise.